**We've just rolled out intent.md. What early signal tells us it's working?**

Track the time from the first conversation to a committed intent.md. That is the leading indicator for capturing intent in Anthropic's AI-native SDLC playbook, where intent.md is the Markdown proto-spec an originator produces by brainstorming with Claude. You read the measure from the Git history on the intent home, the shared, version-controlled place where the files are committed, since that history records author and timestamp. The playbook expects the figure to drop from a multi-week cycle of elicitation and refinement to a matter of hours.